# Converting a blocking tool loop to Claude async tools

Suppose your Python tool loop on the Claude Messages API blocks for minutes while a test suite runs. Async tools remove that block on models that support them. You call the API yourself, because the SDK's tool runner doesn't support async tools. These steps follow Anthropic's tutorial program.

**1. Sort your tools by speed.** When Claude calls the slow tool, `run_tests`, start the work in the background and reply at once with a *running result*:

```python
{
    "type": "tool_result",
    "tool_use_id": tool_use_id,
    "content": f"Started the tests of {package}. They are still running.",
    "status": "running",
}
```

A quick tool such as `list_packages` gets its final result on the spot, even with tests in progress.

**2. Stop appending results blindly.** One call can now produce more than one result, so look at the end of the history first. Results that come after a response from Claude need a new `user` message. When no response follows the previous results, reuse that message, and let a call's newer result replace its older one.

**3. Track the open results message.** A dict keyed by `tool_use_id` covers both cases:

```python
last_results: dict[str, ToolResultBlockParam] = {}


def add_response(content: list[ContentBlock]) -> None:
    if content:
        messages.append({"role": "assistant", "content": content})
        last_results.clear()


def add_results(results: list[ToolResultBlockParam]) -> None:
    if last_results:
        messages.pop()
    for result in results:
        last_results[result["tool_use_id"]] = result
    messages.append({"role": "user", "content": list(last_results.values())})
```

Only a response with content is stored and empties the dict. A filled dict means that the last message holds results, so `add_results` removes it and appends an updated version.